"Heuristic only" is the label for an aggregation result obtained without a dedicated predictor, namely Aggrescan3D, CamSol, TANGO/WALTZ or NetSolP. The heuristic slides a window of 5–7 residues along the binder sequence and flags unburied stretches that score high on both β-propensity and mean Kyte–Doolittle hydrophobicity. Licensing affects which predictors can be run: NetSolP and Aggrescan3D standalone are openly distributed, whereas academic/commercial restrictions apply to TANGO, CamSol and NetMHCIIpan. These points are stated in the Binder Gauntlet developability reference in Anthropic's anthropics/life-sciences repository.